Error handling in the Model Context Protocol (MCP) has two Final Standards Track Specification Enhancement Proposals (SEPs): treating input validation errors as tool execution errors is SEP-1303 (created 2025-08-05), and a standard error code for a resource that is not found is SEP-2164 (2026-01-28). Transport has two more of the same type and status: SSE polling via server-side disconnect in SEP-1699 (2025-10-22) and standardized HTTP headers for the Streamable HTTP transport in SEP-2243 (2026-02-04). Conventions for OpenTelemetry trace context propagation are documented in SEP-414 (2025-04-25), likewise Final and Standards Track.